# Glossary: terms for serving an MCP server through a Claude Enterprise tunnel

**Route.** One line in the tunnel stack's configuration that pairs a name with a server's internal URL:

```yaml
docs: http://docs-mcp.example.corp:8080
```

A tunnel stack must have one route or more. The ceiling is 100: beyond it, the tunnel client cannot connect, and all of its routes are lost at once, including the older ones.

**Route name.** The left side of that line, made of lowercase letters, digits, and hyphens. `docs-v2` is valid, while `Docs_V2` is not.

**Internal URL.** The right side, written as `scheme://host:port`. It never carries a path.

**Tunnel domain.** The domain displayed on the tunnel's page, such as `abc123.tunnel.anthropic.com`.

**Custom connector.** The entry in claude.ai that corresponds to a tunneled MCP server. Each server gets one. A server is served only when it has both a route and a connector, so a server that was routed earlier and never given a connector needs just the connector.

**Connector URL.** The route name, then the tunnel domain, then the server's path: `https://docs.abc123.tunnel.anthropic.com/mcp`. A path such as `/mcp` goes here, since the internal URL has no room for it.

**Owner.** The person who adds the connector in claude.ai, holding either the Owner role or the Primary Owner role.

**Research preview tunnel.** An existing claude.ai tunnel whose page shows a **Beta** badge or **Beta token**, or whose page has no **Connect tokens** section. Any one of those signs identifies it. If you have such a tunnel, read Anthropic's guidance on upgrading from research preview before you add a server.